**Making "our standard format" mean one thing**

A prompt that asks Claude Cowork for a role spec in "our standard format" needs a template behind it, and a job level needs a shared definition. Both stay consistent across managers when the spec template and leveling guide are stored, along with the team charter, in one local folder such as `Hiring / Senior-PM-Growth`. Cowork draws on those files while interviewing the manager and saves the completed spec in the same place. Pointing Cowork at that location makes it the working folder.